`build-agent` is the skill in Anthropic's Small Business plugin that builds a named, reusable skill out of a task the owner does by hand. It tells Claude, "Do not skip the test run." The test means running the new skill on a case where the owner already knows the answer and showing its output next to the result they got by hand. The reason given for requiring it is that an untested skill gets checked manually forever, which saves nothing.